Each entry in `git.allowed_push_refs` grants more than ordinary pushes. In self-hosted Claude Managed Agents, an agent may also force push to any branch that the list allows, and doing so can erase that branch's history. The reach widens with a trailing `/`: `refs/heads/agent/` allows every branch under `agent/`. The self-hosted server can't stop a force push to an allowed branch. Your Git host is the only thing that can, so important branches need protection there.